**Which `wait` call do I answer if Claude never made one?**

*My handler for async tools on the Claude Messages API expects a `wait` call to hold open. This time Claude just ended its turn, and my export job is still going.*

None exists in this case, so your handler needs a second path. Claude calls the wait tool when it has nothing else to do or say until a result arrives, but it can also end its turn with calls still running. Then your application waits on its own until one running call has a result to send, and sends a `user` message with the late results. A late result is a `tool_result` carrying the earlier call's `tool_use_id`:

```json
{
  "type": "tool_result",
  "tool_use_id": "toolu_01",
  "content": "Job 12: export complete, 3 files written."
}
```

It can be the whole message unless Claude's turn-ending response was empty.